**Briefing: Morgan Stanley's work with Claude**

*Document.* Anthropic's article "Morgan Stanley works with Claude to investigate financial differences and help fund administration" is dated December 18, 2026.

*Main point.* According to the article, Morgan Stanley and Anthropic worked together to create agents that trace information and investigate exceptions. The agents give finance and fund specialists more time for work that calls on their judgment.

*Businesses involved.* Two parts of the firm are covered. The first is the finance function, where an agent helps staff called controllers investigate "breaks," the finance term for differences between records. The second is Morgan Stanley Fund Services (MSFS), which supplies key back-office operations to hedge funds. MSFS has more than 350 hedge fund clients globally and nearly $1 trillion in assets under administration. Its work ranges from keeping clients' books and records to calculating what their funds are worth and serving their investors.

*Stated ambition.* Jessica Zoob, Chief Executive Officer of MSFS, put the goal for her business this way: "Our ambition is to agentify the business, not just automate individual tasks."

*Accountability.* In both businesses, oversight, controls, and outcomes remain the responsibility of Morgan Stanley professionals.

*Outlook.* The article said that shared technology, testing, and monitoring will let teams build on agents that already exist rather than start from scratch each time.